**We're an EKS shop. Is the Helm chart for self-hosted Claude Managed Agents sandboxes GKE-only, and where do I pull it from?**

EKS is supported. The chart, which deploys the dispatcher and the per-session sandbox pods, supports GKE, EKS and other Kubernetes clusters with gVisor. Support comes with known gaps, which the chart's install guide lists, so read those for your cluster first.

Each `sandboxes-vX.Y.Z` release publishes the chart under that release's version at this OCI address:

```
oci://us-docker.pkg.dev/anthropic-public-registry/sandboxes/charts/cma-sandboxes
```

The chart's version matches the tag on the dispatcher and sandbox images from the same release.